**Q: Which parts of the Claude for Manufacturing morning report still need a person to sign off?**

The `daily-production-report` skill treats two outputs as drafts requiring a human, not as actions. One is the reschedule proposal, which is drafted for the scheduler to accept or reject. The other is any breakdown diagnosis carried in from the `breakdown-diagnosis` skill: it stays labelled as advisory unless its contract, the rules governing that record, says a technician confirmed it. The same caution applies to the wording of the page. The report never presents a reschedule, a reserved capacity or a root cause as already approved.